A podcast producer's episode disappeared from its host after someone claimed it used their music. His company's brand manager has just received a drafted reply asking for the episode to be put back, and he wonders whether he can simply paste it into the host's form.

He should not. The draft came from counter mode (`/ip-legal:takedown --counter`) of the takedown skill in Anthropic's ip-legal plugin, part of the claude-for-legal repository. That mode closes with a note for the reviewer, shown in chat only:

> This is a draft counter-notice for attorney review, not a counter ready to send. Sending it is a sworn statement and consents to federal court jurisdiction in the claimant's district. A licensed attorney reviews before submission. Do not send this unreviewed.

His next step is to bring the DMCA counter-notice to a licensed attorney, who reviews it before anything is submitted.